**How to keep the Claude for Legal Company Profile current**

The Company Profile is a single description of your company or firm that all plugins in Anthropic's Claude for Legal repository share. The first plugin you set up writes it, and the remaining plugins read it. Its template is `references/company-profile-template.md` in anthropics/claude-for-legal.

**1. Choose a way to update it.** You can edit the file directly, or you can re-run the `/cold-start-interview` command. Any plugin's version of that command will do, so it need not be the plugin that first wrote the profile.

**2. Review the "Geographic and regulatory footprint" entries.** There are four of them:

- *Jurisdictions we operate in.* The template's sample format is "US (CA, NY, TX), UK, EU (DE, FR), AU, SG".
- *Primary jurisdiction.* This is where the bulk of work happens.
- *Regulators we're subject to.* SEC, FTC, ICO, EDPB, ASIC and OAIC appear as examples, and the instruction is to list "only what applies".
- *Open regulatory matters.* Enter them, or enter none.

**3. Review the "Key people" entries.** Two fields sit under this heading:

```
**GC / Head of Legal:** [Name]
**Escalation chain:** [Name → Name → Name, or "set per plugin"]
```

The first names the GC or Head of Legal. The second is an escalation chain, written as a sequence of named people. If you do not want to record one chain in the shared file, mark the field "set per plugin" instead of listing names.